**Q: We have two deals lined up, a software company and a biotech. What should I add to the default claude-for-legal M&A diligence columns for each?**

The reference file `references/ma-diligence-columns.md`, in the tabular-review skill of claude-for-legal's corporate-legal plugin, lists common additions to its "M&A Diligence — Standard" schema by deal type, and both of yours are covered.

For tech or IP-heavy targets, it suggests columns for source code escrow, open source restrictions, data rights, model training rights and API access.

For healthcare or life sciences targets, it suggests BAA (business associate agreement) presence, regulatory filing obligations, FDA correspondence and clinical trial obligations.

These are suggested topics on top of the standard schema. The file treats its schema as a starting point and says the purchase agreement's reps and the request list drive what matters.